Tool connectivity for Claude comes from MCP (the Model Context Protocol), and task delegation comes from subagents, the specialized assistants that handle discrete tasks for a main agent. Background knowledge is supplied by Projects, moment-to-moment instructions by prompts, and procedural knowledge by Skills. This matching of need to building block is the "What it provides" row of the comparison table in Anthropic's guide "Skills explained."